A PHP type such as `int` or `string` cannot say that an age runs from 0 to 150 or that a value is an email address. When defining structured outputs (Claude responses that follow a JSON schema) with the Anthropic PHP SDK, a developer states those rules in an attribute on each property. That attribute is `#[Constrained]`, imported from `Anthropic\Lib\Attributes\Constrained`.

```php
use Anthropic\Lib\Attributes\Constrained;
use Anthropic\Lib\Concerns\StructuredOutputModelTrait;
use Anthropic\Lib\Contracts\StructuredOutputModel;

class Profile implements StructuredOutputModel
{
    use StructuredOutputModelTrait;

    #[Constrained(description: 'Age in years', minimum: 0, maximum: 150)]
    public int $age;

    #[Constrained(format: 'email')]
    public string $email;
}
```